Character code `00A9` in the Arial font yields the copyright sign (©), and code `2022` in the Symbol font yields a bullet (•) when a Word file is generated with the `docx` JavaScript library. The code is passed as a string in `char`, next to the `font` option:

```javascript
new SymbolRun({ char: "00A9", font: "Arial" })
```

The class that inserts a symbol this way is `SymbolRun`, and both examples appear in docx-js.md, the tutorial in the docx skill of Anthropic's Resume Generator demo.